Two different questions can be asked about a piece of creative work: what is it for, and what does it cost to make? AI Fluency for Creative Work, a course on Claude Academy, gives each question its own tool. Purpose is described by the Creative Value Lens, with its dimensions of Expression, Connection and Distinctiveness, while cost is described by its partner, the Production Lens.